Pub-quiz questions are produced by a C# app in two ways: hosts request them live, and a rehearsal routine fires many practice requests at Claude. The practice traffic buries the live requests in the tracing output, so the developer has been filtering lines by eye.

The Anthropic C# SDK can turn OpenTelemetry spans, the records it emits for its operations, off for a single client. Give the rehearsal routine its own `AnthropicClient` with `OpenTelemetry` set to `false`:

```csharp
AnthropicClient client = new();                                 // live requests
AnthropicClient quietClient = new() { OpenTelemetry = false };  // rehearsal
```

The setting applies to that one client. The tracer provider, the object that collects the SDK's spans through `.AddSource("com.anthropic.sdk.csharp*")`, needs no change, and it keeps receiving spans for the live requests made through `client`.